Marisol's background jobs call Claude from Ruby, and her failure handling matches on the text of exception messages to work out what went wrong. She would prefer to branch on the kind of failure and log the server's explanation cleanly.

Upgrading to version 2.5.0 or later of the Anthropic Ruby SDK gives her that. Released on 2026-11-04, version 2.5.0 added error classes for HTTP statuses and for API error codes, so her `rescue` clauses can target a class instead of a string. It also added three methods to `APIStatusError`: `#api_message`, `#error_code` and `#details`. After rescuing an `APIStatusError`, she can log `#api_message`, branch on `#error_code` and inspect `#details`.

The release also added error details types and new error type values. Code that enumerates the error types it knows about should be checked against the new values.